Nobody at the climbing gym has settled what the new route-recommendation assistant should sound like or which tools it needs. The contract developer would rather not start a repository around decisions that will change five times this week.

The Claude Console has a visual interface for creating and configuring Claude Managed Agents agents, meant for iterating on configuration interactively before any code is written. It lives at https://platform.claude.com/workspaces/default/agents/create/ and walks through each field of an agent definition. The developer can sit with the gym's manager, reword the system prompt, switch the model, and revisit the tool choices in the browser. Programming can begin once the two of them are satisfied.

This Console agent builder is in beta on every model, so no model choice takes it out of beta. Managed Agents is available on the Claude API and Claude Platform on AWS.